Anthropic's commerce agent blueprint includes reference implementations of two agents. One is a shopping agent, which serves customers, and the other is a merchant agent, which supports the people running the store. The implementations cover four kinds of platform: retail, travel, telecom and ticketing. The blueprint also includes a Claude Code plugin to help a team get started.